A sample-to-publication pipeline, dashboards for analysis, games for citizen science and tools for internal use were all built by one scientist-founder working with Claude as primary coding partner. According to the description of the Code with Claude session "Claude can code, experts still matter: building BioKEA's biodiversity stack," these pieces were parts of the full biodiversity discovery stack at BioKEA.